Help text is being written for a potluck planning app. Its Go backend uploads sign-up sheets for Claude to read, each with a one-day lifetime, and the draft tooltip says, "Your sheet is deleted after 24 hours."

That sentence claims more than the Claude API's Files API promises. The lifetime comes from this field of `anthropic.FileUploadParams`, passed to `client.Files.Upload` in Go SDK 1.65.0 or later:

```go
ExpiresInSeconds: anthropic.Int(86400),
```

It sets when the file expires, and a message that references an expired file fails. Expiry is not a guaranteed-deletion control, though. Before relying on it for data handling, the developer should read File expiration at `https://platform.claude.com/docs/en/build-with-claude/files.md`. A more accurate tooltip says that the sheet can no longer be used in questions after 24 hours.